Advanced SSO, advanced SCIM provisioning and SCIM-managed membership each restrict what the Admin API can write to members of a Claude Enterprise organization. When the identity provider manages roles, through advanced SSO or advanced SCIM provisioning, a role update with `POST /v1/organizations/users/{user_id}` returns 400. When it manages membership through SCIM, a removal with `DELETE /v1/organizations/users/{user_id}` returns 400, and the identity provider is the only place where the member can be removed.